**Q: I reuse the same long prompt prefix all day on Opus 5.6. Does writing it to the cache cost more than sending it normally?**

A: Yes, writes cost more than regular input, and reads cost far less. Claude Opus 5.6 has a base input price of $4 per million tokens, and its prompt caching prices compare as follows:

- 5-minute cache write: $5 per million tokens
- 1-hour cache write: $8 per million tokens
- Cache read: $0.20 per million tokens, or 5% of the base input price

For a 100,000-token prefix, that's $0.50 for a 5-minute write, $0.80 for a 1-hour write, and $0.02 for a read, against $0.40 as plain input. The 5% read rate isn't universal across Claude models, so check it again if you change models.